Rising CPA (cost per acquisition), lower ROAS (return on ad spend) and weaker lead quality are the symptoms that one skill in the Claude marketplace plugin Facebook Ads Optimizer - Automations.app is meant to diagnose. To do so, it goes through Meta/Facebook Ads Manager exports looking for changes in performance, problems in the funnel and what should take priority. That skill is facebook-ads-account-audit.